A coffee roaster with an online shop likes the design of an open-source retail assistant, but the sample runs on fictional products. Its developer wants a coding assistant to produce the same design connected to the roaster's real catalog and cart, and has been describing the architecture from memory in long prompts.

The sample is part of Claude for commerce, Anthropic's blueprint for shopping and merchant agents, and the blueprint ships with a Claude Code plugin made for this job. The plugin reads the cloned repository as its reference and builds an agent against your own systems, so the design comes from the actual code instead of from a paraphrase. The developer clones https://github.com/anthropics/commerce-agents, follows the installation instructions in the repository README, and then works in Claude Code. The resulting agent is the roaster's to maintain, because the blueprint is a reference implementation and not a hosted service.